Priya runs a small landscape design studio and has a folder of notes, photos and a rough outline for a new garden service. She wants something presentable for a homeowners' association meeting and has no designer on staff. Browsing the Claude Marketplace, she finds Gamma, which is listed there as a visual communication platform powered by Claude.

According to its listing, Gamma turns ideas or existing content into polished presentations, documents, websites and more in minutes. Both starting points apply to Priya: she could begin from her bare idea for the service, or from the outline she already wrote. The output formats named in the listing also cover her options, since she might want slides for the meeting, a document to leave behind, or a website. The speed and polish are Gamma's claims as stated in its marketplace entry.